**Wake-up message after `wait`: exact JSON?**

*Tests finished, `wait` call still unanswered. Claude Messages API, async tools.*

Append one `user` message whose `content` array holds two `tool_result` blocks:

```json
{ "role": "user", "content": [
  { "type": "tool_result", "tool_use_id": "toolu_02", "content": "A result arrived." },
  { "type": "tool_result", "tool_use_id": "toolu_01", "content": "227 passed, 1 failed: test_login" }
] }
```

Here `toolu_02` is the ID of the `wait` call. The ID `toolu_01` belongs to the slow `run_tests` call, which you answered earlier with `status: "running"`. The second block has no such status, which makes it a final result that ends the call. No request is open while you wait, so your application sends this message once the outcome is ready. Async tools need Claude Opus 4.8 or a newer model and no beta header of their own.